The firmware team at a small robotics manufacturer keeps its code on a Git server it runs itself, reachable from the public internet. Its lead, Hana, assumed that automated vulnerability review from Claude was out of reach, and she planned to mirror everything to GitHub first.

The mirror is unnecessary. Claude Security, the codebase vulnerability scanner in beta for Claude Enterprise plans, can scan repositories that aren't on GitHub. A Claude Security project, which groups the repositories to be scanned, can use repositories on GitHub.com, on GitHub Enterprise Server, or on other Git servers accessed with an auth token. That last group includes publicly accessible self-hosted Git servers such as Hana's.

She enters the repository's https address and an auth token that can read it. Her server must also allow inbound traffic from the Outbound IP addresses list so that Claude Security can reach it.